Reporters using a newsroom research assistant complain that they stare at a spinner, unable to see progress or change course when the agent chases the wrong story.

The session event stream in Claude Managed Agents (beta) covers these needs. It is how an application sends events, streams responses, and interrupts or redirects a session while it runs. Incoming events include `agent.tool_use` and `session.status_idle`. Outgoing events go through `client.beta.sessions.events.send` in the Python SDK. Here the app denies a tool call that was waiting for approval and explains what to do instead:

```python
client.beta.sessions.events.send(
    "sesn_011CZkZAtmR3yMPDzynEDxu7",
    events=[
        {
            "type": "user.tool_confirmation",
            "tool_use_id": "sevt_011CZkZcNqT9bT4Xuw6Zr3Mo",
            "result": "deny",
            "deny_message": "Use the 2024 archive instead.",
        },
    ],
)
```

A confirmation is valid only for a call whose `evaluated_permission` is `ask`. After an interrupt, the app should skip any custom tool call that closed before it ran.